Model prompts, model responses, tool inputs and tool outputs make up what an Anthropic telemetry destination counts as the "content" of an exported span. That definition decides what the per-span size limit measures. The limit is exposed in the Anthropic Terraform provider as `max_content_bytes`, inside the `traces` block of the `anthropic_beta_telemetry_destination` data source, which describes an OpenTelemetry OTLP/HTTP destination.